**Permission modes in Claude Code**

A mode in Claude Code determines how often Claude stops to ask before it acts. The two to understand first are auto mode and manual mode.

New sessions in the terminal and in VS Code begin in *auto mode* by default. Claude proceeds without routine permission prompts, while a separate model, called the classifier, checks actions such as shell commands and network requests.

In *manual mode*, Claude asks before it changes a file and before it runs most commands. A user who wants these prompts presses Shift+Tab until the status bar reads "manual mode on," or selects "Manual" in the mode selector of Claude Desktop. Shift+Tab works at any time and steps through four modes in this order: Auto → Manual → Accept edits → Plan.

When Claude proposes a change in manual mode, it displays a diff, which is a view of what would be altered, along with three responses:

- **Yes** applies this one change only.
- **Yes, and don't ask again for edits** auto-approves file edits for the remainder of the session.
- **No** rejects the change and lets the user explain why.

The second option is worded for file edits specifically, and its effect lasts until the session ends.

Git provides the way back from a bad result. The repository's history remains untouched until the user commits, so when a change from Claude Code turns out differently than expected, `git checkout` will undo it.